`localhost:8080` is the address on which cloudflared, the tunnel connector, passes traffic to the proxy in Claude Platform's MCP tunnels (research preview). From there the proxy, Anthropic's routing container, takes over. It terminates inner TLS (the encrypted session that began at Anthropic's back end), validates that the upstream IP falls within an allowed range, and sends the request to the upstream MCP server in your private network. The server's response retraces the route in reverse.